Consolidation day at an aquarium: the developer edits an old host rule so that it covers only the membership portal, gets a conflict response, and marks the task finished. Later she reads the old rule and finds its original, wider host list intact.

The edit never happened. Her tool calls the Claude Tag API, which is in beta for Claude Enterprise organizations only, and the rule is a Bundle's domain entry. An update that would give an entry the same `match` and `action` as another entry in the Bundle is refused with `domain_already_exists` (status `409`). The entry she tried to update still allows or blocks what it did before. Her next step is to look at the existing entry, whose ID is in `error.details.domain_id`. If that entry replaces the old one, she deletes the entry that she tried to update.